Audio, pictures, charts, flowcharts and tables each have a slide tool named for them in one Claude marketplace presentation plugin. For media there are `createSdkPresentationSlideAudio` and `createSdkPresentationSlidePicture`. For structured content, where the names carry the word Structured, there are `createSdkPresentationSlideStructuredChart`, `createSdkPresentationSlideStructuredFlowchart` and `createSdkPresentationSlideStructuredTable`. All five belong to the Zoho Show plugin for Claude.